**Q: As an admin, how do I limit which models developers can choose in the Claude Code CLI? And what about the Default option?**

Set `availableModels` in Claude Code's managed settings to control which models users can pick. To cover the Default option as well, add `enforceAvailableModels`.

When Claude Code runs on a cloud provider, these managed settings reach users by file or OS policy, or through a Claude apps gateway.

One warning applies: this list sets what users can pick inside Claude Code and is not a hard limit. Sessions on a cloud provider authenticate against that provider and are governed by its access policies, so hard limits on model access must be set at the provider.